# MCP SEP review queue: submissions

The SEP review queue, at https://voting.modelcontextprotocol.io/p/seps, receives proposals for the Model Context Protocol (MCP). A SEP is a proposal to change the MCP specification. Submissions are made by a working group lead or a Core Maintainer, and the queue accepts them year-round. Submitting a proposal does not guarantee that it gets review time or that it is included in a release.